**Carving exceptions out of a domain wildcard**

A wildcard in `allowedDomains` can permit many domains at once, including some that a Claude Code user wants kept out. Release 2.1.113 of Anthropic's coding tool added a way to block those particular domains despite the broader wildcard. The setting that does this is named `sandbox.network.deniedDomains`.